# Worked Example: An Administrator in the Middle of a Pilot

Dana helps run her company's Claude Enterprise pilot and will keep the deployment running afterward. Each week she opens the admin console, where she opens connectors, reads the analytics dashboard, decides which team gets access next, and takes another look at spend caps. A kickoff with stakeholders is coming, and she needs a plan to present.

She picks the Claude Academy course "Deploying Claude Enterprise with Confidence." It is meant for people who lead or assist with a rollout and will maintain it, and mid-pilot is one of the stages it serves, along with before provisioning and rebuilding. Her weekly console routine matches the learner it has in mind.

In Lesson 1 Dana meets the work-along companion, which records what she decides and who owns it. She fills it in as the lessons progress through the five configuration decisions: Structure & Identity, Access, Governance, Spend, and Visibility.

By the end, the companion has turned into her rollout plan, which she keeps. At kickoff she walks the stakeholders through it. When someone asks why she picked one option over another, she defends the decision. When someone proposes changing a setting later, she weighs what that change would cost and predicts how it would cascade across the other settings. These are the skills the course sets out to teach.